Two independent traces settle whether PingFederate is sending Claude conflicting emails. One follows provisioning: open the SCIM provisioning connector or outbound provisioning channel for Claude and identify the directory attribute behind the email it sends. The other follows login: in Claude's SP Connection, follow the email entry in Attribute Contract Fulfillment to its IdP adapter or LDAP data store. When they arrive at different directory attributes, the Enterprise or Console organization has an SSO/SCIM email mismatch.